Allocating a new RGB buffer only when the resolution changes is the optimization that the Zoom plugin's Windows Video SDK guide shows for raw frames. The frame-receiving delegate remembers `rgbBuffer`, `bufferWidth` and `bufferHeight`, and inside `onRawDataFrameReceived` it compares them with each frame's size:

```cpp
int w = data->GetStreamWidth();
int h = data->GetStreamHeight();

if (w != bufferWidth || h != bufferHeight) {
    delete[] rgbBuffer;
    rgbBuffer = new unsigned char[w * h * 3];
    bufferWidth = w;
    bufferHeight = h;
}
```

The partner-built plugin, found in Anthropic's knowledge-work-plugins repository, places this check in `OptimizedRenderer`, an implementation of the Zoom Video SDK's `IZoomVideoSDKRawDataPipeDelegate`.